Hana, a data analyst, uses `Hana_Data` as her handle elsewhere and wants something similar on Claude. That exact form won't work as a Claude username, the unique public @name that is in beta on Ultra plans, because capitals and underscores aren't among the allowed characters.

A Claude username must follow these rules:

- It is 2 to 30 characters long.
- It can include lowercase letters, numbers, and single hyphens.
- It has at least two letters.
- It starts and ends with a letter or number.
- It has no more than six digits in a row.

So `hana-data` fits the format. `hana--data` fails on the double hyphen, `-hana` on its first character, `h42` for having one letter, and `hana1234567` for seven consecutive digits. She should settle on a version she likes, since she can't change it after choosing.